**Q: I've got web search and several tools connected in my personal Claude account. When I mention @Claude in a team Slack channel, is it using those?**

Channel tagging draws on a different set of access. In Claude Tag (beta, Team and Enterprise plans), what Claude can use depends on where in Slack you talk to it.

In a direct message, or in the AI assistant panel on the right side of the Slack window, Claude has the capabilities you enabled in your own Claude account, such as web search and your connected tools.

Tag @Claude in a channel, and it acts under your organization's identity instead. There it uses the tools and access that an admin set up for that particular channel. To work with your own connected tools, use a direct message or the panel.